A sales director wants an early read on whether to pursue a job, but the customer has not yet answered two questions. She expects to be told to wait.

The intake form contract in the claude-for-manufacturing plugin does not hold the bid recommendation back. The recommendation still exists while questions are outstanding; it never waits. The required boolean `recommendation_provisional` is true while any question is open, marking the recommendation as subject to change.

When the recommendation is provisional, `would_change_recommendation` becomes required. It is a list of objects, and each one names the open question, the line it affects (or `all`), and what that line's recommendation becomes under which answer. The director gets a recommendation now and can read which customer answer would flip which line.